The developer portal reports several kinds of usage for a plugin listed in Anthropic's directory, the catalog inside Claude where people find and add plugins and connectors. The figures cover installs, versions, how often each skill runs, how often each MCP server runs, and error rates. A skill teaches Claude a workflow through a `SKILL.md` file, and an MCP server gives Claude access to the builder's product or data.